**Do I owe a tool result after pause_turn?**

*Got `stop_reason: "pause_turn"` from the Claude API, and the last block is a `server_tool_use` with no result. I assume I have to supply one?*

No. `pause_turn` means the API paused the loop in which it runs server tools, such as web search, during a long turn. The content may end on a server call that hasn't executed, but a paused response never leaves a client `tool_use` block waiting for you. To continue, send the assistant content back unchanged as an `assistant` message, with the same tools defined, and add no `tool_result`. One condition applies: if the request enables Resumable Messages, which are in beta, you continue the paused response with its resumption token.